**How much capacity does a Salesforce org have left?**

Remaining capacity for storage (`DataStorageMB`, `FileStorageMB`), email (`SingleEmail`, `MassEmail`), daily activity (`DailyApiRequests`, `DailyBulkApiBatches`, `DailyBulkV2QueryJobs`, `DailyAsyncApexExecutions`, `DailyStreamingApiEvents`) and `HourlyTimeBasedWorkflow` can be read from a single endpoint. Every entry comes back as `{Max, Remaining}`, and further limits beyond these are included. The endpoint is `GET /limits`, as described in the Salesforce REST API reference of the salesforce-api skill in anthropics/claude-tag-plugins.